For pods on Google Kubernetes Engine (GKE) to reach the Claude API with Google-signed tokens through Workload Identity Federation (WIF), two steps are needed on the Google side. The cluster gets GKE Workload Identity enabled, and the Kubernetes service account is tied to a Google service account by address:

```yaml
apiVersion: v1
kind: ServiceAccount
metadata:
  name: inference-worker
  namespace: prod
  annotations:
    iam.gke.io/gcp-service-account: inference-worker@my-project.iam.gserviceaccount.com
```

The link is expressed by the `iam.gke.io/gcp-service-account` annotation.